**Five instincts that fail in linked billing, and what works**

Linked billing, a beta feature of Claude Platform OAuth, charges Claude API requests to a customer's Claude organization through a *connection* to one of your user profiles.

**"Ask the customer to relink."** A new connection doesn't help when 403 `user_profile_billing_not_authorized` comes from your own request. The request must name the profile that this customer linked and authenticate as the operator service account of the app they linked through, or with that connection's access token. Another app's service account is refused if the customer never linked through that app.

**"Keep the token; it's the same customer."** An access token works only for the connection that issued it. Once that connection ends, its token can draw that 403 or a `401 authentication_error`, even after a relink. Use the new connection's token.

**"The code identifies the cause list."** A request that fits both `user_profile_billing_not_authorized` and `user_profile_not_billable`, such as a wrong credential for an unlinked customer, can get either. Check the other code's causes when one list explains nothing.

**"Retry until it works."** Resending after a `402` or `403` changes nothing while the cause lasts, apart from a new connection's first seconds. Refusals before Claude starts a reply bill no one. To pay yourself, resend as your operator service account, not with the customer's token, setting `bill_to: "self"` in `billing_policy`. Organizations limited by Anthropic to billing customers can't do this.

**"The exchange failed, so restart approval."** An `unauthorized_client` refusal leaves the 5-minute authorization code usable. Fix the app's setup in the Claude Console and exchange it again, allowing a few minutes for changes to reach `auth.claude.com`. Reapproval is needed once the code expires. For causes other than app setup or a service account that no longer exists, contact Anthropic support or your account team.